The Compliance API's Activity Feed covers six areas of activity across an organization: authentication, chat, file, project, administrative, and platform. Anthropic serves it at `/v1/compliance/activities`. Results are ordered in reverse chronological order, so the most recent entry appears at the top. Each entry has a `created_at` timestamp, and when two entries share the same value, their activity IDs decide which is listed first.